### Scope of the basic custom tool loop

The basic Python streaming loop for Claude Managed Agents custom tools matches on `event.type`, then on `event.evaluated_permission`. The only tool event it covers is `agent.custom_tool_use`. Approving built-in and MCP tools takes an extra branch, where `approve` is yours to write:

```python
if (event.type == "agent.tool_use" or event.type == "agent.mcp_tool_use") and event.evaluated_permission == "ask":
    client.beta.sessions.events.send(
        session_id=session.id,
        events=[{
            "type": "user.tool_confirmation",
            "tool_use_id": event.id,
            "result": "allow" if approve(event) else "deny",
        }],
    )
```

The loop also ignores dropped streams and restarts, halts on a tool error or failed send, and still runs a tool whose call an interrupt closed before the tool started.